Security teams need to see how Claude is configured, what it does on company devices, and how data is handled, according to Anthropic. To serve those needs, Anthropic announced on November 5, 2026 a security center for reviewing settings, generally available inference hooks for applying policies, and centralized management for company-wide settings. It also added access controls: Admin API member sign-out, an IP allowlist admins manage themselves, and a block on outside Claude accounts in Claude Desktop on managed computers. All of these are Claude Enterprise features, and the Help Center lists some exceptions during beta.